A scheduled task and the sessions that its runs started share one fate: when a user deletes the task, those sessions are deleted with it. Each session is a single conversation with Claude, and its transcript holds the prompts, responses, tool calls and tool results. After the deletion, the Compliance API's remote session endpoints, which are limited to Claude Enterprise organizations, stop returning these sessions, and the API has no way to recover them. The user can delete the task at any time.